An IT support lead receives a ticket from someone on an older Claude Code install. The user's MCP (Model Context Protocol) server gets its token from a script and was never meant to use browser sign-in, yet the error reads `Incompatible auth server: does not support dynamic client registration`.

That message may be hiding a rejected credential. Before v2.1.248, Claude Code ran OAuth discovery even for a server whose `headersHelper`, the command that supplies request headers, provided the `Authorization` header. The discovery could fail with the dynamic client registration error instead of reporting that the server refused the credential. From v2.1.248 on, an HTTP 401 or 403 from such a server produces `Server rejected the Authorization header minted by the configured headersHelper`, with no OAuth fallback. The lead should have the user check that the helper prints an `Authorization` value the server's endpoint accepts.